**Q: Where do the measured savings expectations in the Claude API cost-optimization workflow actually come from? I'd like to cite them.**

They trace to two published Anthropic sources. The first is the platform guide "Optimizing for cost and intelligence". The second is the cookbook "Cost optimization on the Claude API", a runnable worked example that takes the whole workflow from end to end:

`https://platform.claude.com/cookbook/cost-optimization-cost-optimization`

When you cite them, present the results as directional. They give the direction and rough size of each effect in Anthropic's published runs, and they are not guarantees. The per-model figures change with each model release. A number becomes true for your project only after you validate it there, one change at a time against your eval.